Claude Fable 5.2 has two behaviors to watch in long agentic work. First, on long, multistep tasks a turn can end before the work is done: the model lists what remains, offers to continue, or stops at an ordinary obstacle. This is more frequent at `low` and `medium` effort. Second, long runs of tool calls can pass with little user-facing text, and the first tool call might come with no statement of what the model is about to do.